Scope and effort are the two things that shape a scan by the Claude Security plugin for Claude Code. Scope is how much of the tree the scan looks at, and effort is how much work it does there. When the user doesn't specify them, the plugin reads the repository first: the size of the tree, which directories hold real code, the current branch, and whether there is a diff. It then offers concrete choices with each option's cost stated, includes an "I don't know" answer that resolves to a sensible default, and says what it settled on before work starts.